**Printing Claude's reply as it streams, in Ruby**

To show a reply on screen piece by piece, you need only the fragments of text and none of the other stream events. With the Anthropic Ruby SDK, open a stream through the client's `messages.stream` helper, which returns a `MessageStream`, and loop over an iterator restricted to text deltas. That iterator comes from the `.text` method.

```ruby
stream = anthropic.messages.stream(max_tokens: 1024, messages: [{role: :user, content: "Say hello there!"}], model: :"claude-sonnet-5-6")
stream.text.each { |text| print(text) }
```